A nonprofit organization looking for a reduced price on Claude should consider the Team and Enterprise plans rather than an individual plan like Pro. Discounted pricing on those two plans is open to nonprofits that are eligible, and the name to look for is Claude for Nonprofits.